Replacing a deprecated Zoom JWT app takes five steps, and removing the old app is the last of them. A developer begins by creating a new Server-to-Server OAuth app and requests the same scopes (permissions) for it. The code is then updated to use the OAuth token endpoint, and the result is tested thoroughly. Only after testing is the JWT app deleted. This sequence is laid out in the REST API authentication guide of the Zoom plugin, a partner-built plugin in Anthropic's knowledge-work-plugins repository.